**How an MCP client finds a server's resource templates**

Before a client can build URIs for parameterized resources, it needs to learn which URI templates a Model Context Protocol (MCP) server offers. Under specification version 2026-07-28, that discovery is one JSON-RPC request that can be paginated and cached, and it may carry a `cursor` value in `params`. The method to send is `resources/templates/list`:

```json
{"jsonrpc": "2.0", "id": 3, "method": "resources/templates/list", "params": {"cursor": "optional-cursor-value"}}
```

This shortened form does not show `_meta`, but the required `_meta` fields MUST be present on every MCP request that is actually sent.